**Approved at noon, changed at two**

Farah's team already requires two people to sign off on pull requests that Claude opens from Slack. One afternoon both reviewers approve, someone then asks Claude for "one more tweak," a new commit lands, and the pull request still shows as approved although nobody has read the latest code.

The missing piece is GitHub's option to dismiss stale approvals when new commits are pushed. With it on, an approval doesn't carry over to a later push.

Teams that require a second approval on Claude Tag's pull requests should turn it on whichever method they chose: GitHub's setting that requires two approving reviews, or a custom status check that only Claude's pull requests must pass. Both methods are set in a branch protection rule or ruleset on each branch Claude opens pull requests against, so Farah adds stale-approval dismissal for those same branches.